**A build breaks on two missing types**

Sanjay upgraded the dependencies of his agent dashboard and the TypeScript build failed. The compiler could not find two imported types, both used by a small component that displayed feedback the agent had sent. His first thought was to declare the types by hand so that the build would pass.

That would keep dead code alive. Version 0.3.347 of the Claude Agent SDK for TypeScript removed the `SendFeedbackInput` and `SendFeedbackOutput` types, because the `SendFeedback` tool that they described is gone.

Sanjay deletes the two imports and the component that rendered the tool's calls. He then searches the project for the string `SendFeedback` and clears out the remaining references in his tool lists and switch statements. The removal took effect in 0.3.347, so projects moving from an older version to that one or later need this cleanup if they import the types.